The Task 5 (Report Assembly) reference of the initiating-coverage skill, in Anthropic's anthropics/financial-services repository, describes the final report as the culmination of the equity research work from Tasks 1-4. It sets four targets: comprehensive, professional, actionable and publication-ready. The stated standard is JPMorgan, Goldman Sachs and Morgan Stanley institutional equity research, and the client should come away understanding the company, its valuation and its risks. The repository's README adds that agent outputs are drafts for review by a qualified professional and are not investment advice.